**My colleague says that as long as an MCP response stays under the 8 MiB limit, the model sees every byte. We're building a document-fetch tool for self-hosted Claude Managed Agents. Is she right?**

No. The 8 MiB number describes what the self-hosted server stores, not what the model reads. Long Model Context Protocol (MCP) tool results are shortened, so a large document can be accepted and stored while the model might read only part of it.

What staying within 8 MiB does buy you is avoiding a refusal: above that size, the model gets an error rather than any of the document. For your tool, don't rely on the model having read the whole of a long result. Smaller, more targeted responses make that less of a concern.